**Editing a migration report: four sentences, corrected**

The draft describes a harness being adapted to preserved thinking on the Claude API with Claude Mythos 5.2, where a `thinking` block stays valid only if the system prompt, tools and messages before it return unchanged.

*Draft:* "We started with truncation because it was easiest to find."
*Correction:* Order follows turns of reasoning lost. For each cause, add up `distinct_dropped_blocks` across conversations whose first-break diagnosis carried its pattern; the replay probe's per-conversation summary holds both values. Since an early break drops more blocks, something breaking all conversations at turn 2 outranks something breaking 10% at turn 30.

*Draft:* "Conversation 17 got much better, so we kept the fix."
*Correction:* The unit of decision is the slice, the full set of replayed conversations. A single conversation's swing supports neither keeping nor reverting.

*Draft:* "We run the quality eval first, on every diff."
*Correction:* `prefix_diff.py` comes first, on the first-break pair (the requests where the conversation first breaks). The eval is repeated once that pair is clean, provided an eval exists and the change is a behavior-affecting kind.

*Draft:* "The prompt now updates only when a feature flag really changes."
*Correction:* Rarer rewriting is still rewriting. The transcript is the source of truth, so a flag change belongs in a new message at the tail of the conversation. Nothing the model must learn later is written into the head.